A mid-conversation system message is a `role: "system"` entry placed within `messages` in the Claude Messages API, on select models. When it carries content (`text`, `tool_addition`, or `tool_removal` blocks), it must either precede an `assistant` turn or end the array. It also cannot fall between a `tool_use` block, where Claude calls a tool, and the matching `tool_result`. Breaking either condition produces a 400 error. Here the system message correctly precedes an assistant turn:

```json
[
  {"role": "user", "content": "List the open tasks."},
  {"role": "system", "content": "Use numbered lists."},
  {"role": "assistant", "content": "1. Review the draft."}
]
```